Managers at a car-wash chain notice that some membership lookups never help the agent's answer, yet the server log says nothing about them. The SDK executes those lookups, so the developer is looking for a place to see which ones went wrong.

In the TypeScript SDK, the Claude Managed Agents session tool runner is an async iterable of tool calls. It runs allowed custom tool calls and sends their results, and a `for await` loop over it receives each call. `call.isError` marks a failure and `call.name` identifies the tool:

```typescript
const runner = client.beta.sessions.events.toolRunner(session.id, {
  tools: [lookupMember], // built with betaZodTool
  maxIdleMs: 0,
});
async function runTools() {
  for await (const call of runner) if (call.isError) console.error(`${call.name} failed`);
}
```

`runTools()` runs beside the app's own event loop, because agent messages and confirmations do not go through the runner. Use the latest SDK, as an older runner can run a denied call.